After speeding up a grant-writing chat feature that uses Claude Mythos 5.2 through the Messages API, a nonprofit's developer plans a second piece: an agent on Managed Agents that assembles whole applications. She assumes the same model will write just as quickly there.

The chat feature uses fast mode, which raises output tokens per second by up to 2.5x at premium pricing. On the Claude API, the list for Managed Agents is shorter than the list for the Messages API. Claude Opus 5.5 is available, and Claude Opus 5 is in research preview, with access through your account manager. Claude Fable 5.2 and Claude Mythos 5.2 have fast mode on the Claude API only through the Messages API.

For a fast agent without preview access, she chooses Claude Opus 5.5 and sets `speed: "fast"` on the agent's model object. The chat feature can stay on Claude Mythos 5.2.